**Q: If brand.ai automates the routine brand management work, is the idea that the freed-up budget and people go toward building the brand?**

That is how brand.ai co-founder Chelsey Susin Kantor frames it. In Anthropic's case study on brand.ai, a brand management platform powered by Claude, she said: "Now you can focus those dollars and humans' energy on growing the brand rather than policing it." Her comment follows the case study's report that enterprise clients cut brand compliance costs from $5M annually to a fraction of that. The case study adds that automating routine brand management tasks frees creative teams to focus on strategic work.